An alert rule at a grocery-delivery app finds the right Claude capacity entry by matching the text `Claude Sonnet 4.x`. In code review, a colleague suggests matching on the entry's ID or on its model list instead. All three choices are fragile in the Rate Limits API, where each entry describes one rate limit group.

`group.display_name` is Anthropic's current label for the group. It is for display only, it might change, and only `model_group` entries have it, so the Message Batches API and web search groups couldn't be matched this way.

The entry's top-level `id` differs for each organization, so a rule written for one organization wouldn't match the same group in another.

`models` changes when Anthropic moves a model between groups.

The alert should match on `group.id`, the opaque `rlg_` identifier that is the same in every organization and never changes. `display_name` can still appear in the alert's text.